**Q: I write ES|QL every day. Which tools in Claude's Elastic Cloud Serverless plugin deal with ES|QL specifically, and is it one tool or several?**

There are two. The Elastic Cloud Serverless plugin for Claude includes these tools with ES|QL in their names:

```
platform_core_generate_esql
platform_core_execute_esql
```

One is named for generating ES|QL and the other for executing it. Both carry the `platform_core_` prefix, which 14 of the plugin's 21 tools share. Running ES|QL queries is also the first capability that the plugin's Claude marketplace listing names when describing what you can do after connecting Claude to an Elastic Cloud Serverless project.